**A pre-install checklist for cluster and workstation**

Three CPUs and 3 GiB of memory in total requests is the room a Kubernetes cluster needs: two running pods plus the one a rollout adds, at 1 CPU and 1 GiB apiece. The tooling has version floors as well. Helm must be 3.19 or newer and cosign 3 or newer, alongside OpenSSL 3, `kubectl`, and either bash or zsh. Those are the deployment prerequisites for the Claude Enterprise MCP tunnel stack.